Refusing only `DELETE`, or only paths under `/admin/`, looks like a precise way to restrain Claude Tag on a host, yet it leaves gaps. The service may offer an equivalent action by another method or at another path. Meanwhile the requests still permitted to that host get decrypted by Agent Proxy, which breaks client certificates and certificate pinning and can make some tools fail. For these reasons, a Bundle's block entry should cover the entire host whenever that is possible. Block entries are domain entries in the Claude Tag API, which is in beta for Claude Enterprise organizations only.